**Q: Claude Sonnet 4 API prices at the 1M context launch?**

A: The price depended on prompt length, with a threshold at 200K tokens. At the August 2025 launch of the 1M token context window, Claude Sonnet 4 pricing on the Anthropic API was as follows, where MTok means one million tokens:

| Prompt size | Input | Output |
|---|---|---|
| Prompts ≤ 200K | $3 / MTok | $15 / MTok |
| Prompts > 200K | $6 / MTok | $22.50 / MTok |

Prompts over 200K tokens therefore cost twice as much per input token, while the output rate rose from $15 to $22.50 per million tokens. Anthropic said the adjustment accounted for increased computational requirements.